**Agentic turn: the unit a task budget covers**

An agentic turn is everything Claude does in response to one user message that carries no tool results, and it can span several Claude API requests. The first request carries the user message. When the model calls a tool, it stops with `stop_reason: "tool_use"`, and the next request resends the history with a tool result appended. This repeats until `stop_reason: "end_turn"`. All of those requests draw on one `task_budget` countdown, an advisory token allowance. Task budgets are beta (header `task-budgets-2026-03-13`) on supported models such as `claude-opus-5-6`.